**A mode appears in a channel that showed none**

An empty field on one request and `{"type": "mention_only"}` on a later one need not mean that Claude's behavior just changed. Someone may have selected that mode in Slack without it being stored, perhaps before the channel's setup, and it governed Claude's replies in the meantime. The later response simply surfaces it. Caching the first `null` as final would miss this. The field is the `reply_mode` of a Slack channel in the Claude Tag API, a beta that only Claude Enterprise organizations can use.